**Plan acceptance and session titles in Claude Code**

Accepting a plan in Claude Code has a side effect on the session's name. Besides exiting plan mode and letting Claude start editing, acceptance gives the session a generated title based on the plan. There is one exception: if you have already named the session, the generated title isn't applied and your name stays in place.